No session can start in Claude Managed Agents until its agent exists, and that dependency fixes the order of a minimal Go program. Step one defines the agent, a versioned object that many sessions can reuse, by passing `anthropic.BetaAgentNewParams` to `client.Beta.Agents.New`. Step two passes `anthropic.BetaSessionNewParams` to `client.Beta.Sessions.New`, naming the agent. A web service repeats only step two per request, using the agent ID it saved earlier:

```go
// storedAgentID was returned once by client.Beta.Agents.New during setup
session, err := client.Beta.Sessions.New(ctx, anthropic.BetaSessionNewParams{
    Agent: anthropic.BetaSessionNewParamsAgentUnion{
        OfString: anthropic.String(storedAgentID),
    },
    EnvironmentID: environment.ID,
})
if err != nil {
    panic(err)
}
fmt.Println(session.Status)
```